**Design note: data access in Claude enterprise search**

Enterprise search, available on Claude's Team and Enterprise plans, is a project named "Ask Your Org" that answers questions from an organization's own tools. Three design choices shape how it handles company data.

*Retrieval without an index.* Search results come from MCP calls (MCP is an open standard) made to the connected services. Anthropic's systems hold no index of data from those services for serving queries. When someone asks a question in the project, Claude searches across all of that person's connected sources, for example Google Drive files, Gmail threads, Slack conversations and SharePoint documents. It merges the findings into one response and cites the sources.

*Access that follows the user.* Connectors, the integrations with each service, are authenticated by every user with their own credentials. A person sees results only from data that they already have permission to open in the original system, so two colleagues with different permissions are searching different sets of content. The organization's existing security controls and policies govern all data access.

*Configuration that Anthropic maintains.* Anthropic manages the project's system prompt, optimizes it for search and delivers improvements automatically. The project is automatically provisioned for the organization and comes with guided onboarding that recommends connectors. A standard Claude project works differently on each point: a user creates it as a general-purpose workspace, can customize its system prompt, configures connectors manually each time, and finds it static unless someone changes it by hand.